**The "New Session" command in Claude Code for VS Code**

"New Session" is the current name of a command in Claude Code's VS Code extension that was previously called "New Conversation". Anthropic renamed it in Claude Code 2.1.334. That release also changed the wording across the extension's panel: menus, dialogs and notices now use the word "session" in places where they used to say "conversation" or "chat".